Having inherited a university's Claude Enterprise tenant from a colleague who retired, a systems analyst first needs to find out which groups exist, and then to look at one of them on its own. Two read endpoints in the Claude platform's organization API cover both steps:

```
GET /v1/organizations/rbac_groups
GET /v1/organizations/rbac_groups/{rbac_group_id}
```

The first, List RBAC Groups, returns the RBAC Groups in the Claude Enterprise tenant, so it answers the question of what is there. The second, Get RBAC Group, retrieves a single RBAC Group by its ID, which the analyst puts in place of `{rbac_group_id}` in the path. Both use the `GET` method, and the two paths differ only in whether an ID follows `rbac_groups`.